Midway through a long incident discussion, Mei, an on-call developer, hears that an admin has just connected the paging service for the channel. She keeps asking Claude general questions in the same thread and wonders why it isn't drawing on the new data.

This comes down to how Claude Tag threads get connectors. New threads pick up a newly added PagerDuty connector on their own. A thread that already existed needs a nudge: someone asks Claude to use the service by name.

Mei can stay where she is and write something like "@Claude use PagerDuty to show who is on call right now." Starting a new thread in a channel where the connector is on also works, with no need to name the service first.